Pasting the word "Default" into a config field didn't work for a developer building a bakery's wholesale-order assistant. The field wants an identifier for his workspace, and he only knows the workspace by name.

In Claude Models on Google Cloud (Anthropic managed), the Claude API reached through a Google Cloud project, every workspace has an ID that begins with `wrkspc_`, such as `wrkspc_01AbCdEf23GhIj`. The IDs are shown in the Claude Console under **Settings > Workspaces**. The way in is the **Open Claude Console** button on the Claude page in the Google Cloud console.

Of the three predefined IAM roles, only `roles/claude.admin` opens the Claude Console. If he can't open it, he asks someone who can to send him the ID, then exports it:

```bash
export ANTHROPIC_GOOGLE_CLOUD_WORKSPACE_ID="wrkspc_01AbCdEf23GhIj"
```